`'onUserJoin'` is the correct spelling of the user-join event name passed to `ZoomMtg.inMeetingServiceListener` in the Zoom Meeting SDK Web. Event names for this listener are case-sensitive, so a capital first letter or a hyphenated form does not match, and the callback never triggers. The partner-built Zoom plugin in anthropics/knowledge-work-plugins shows the contrast in its troubleshooting guide:

```javascript
// Event names are case-sensitive
'onUserJoin'  // Correct
'OnUserJoin'  // Wrong
'on-user-join' // Wrong
```